**JWT Bearer Assertions in MCP's OAuth Client Credentials extension**

JWT Bearer Assertions are defined in RFC 7523 and are one of the credential formats of the OAuth Client Credentials extension for the Model Context Protocol (MCP). The client signs a token with its private key and presents that signed token as proof of its identity. The authorization server then validates the signature using the public key registered for that client.